Legacy ZDR stops at the Claude Console. Anthropic's legacy zero data retention arrangement, under which prompts and responses are not stored at rest after an API response is returned (apart from what is needed to comply with law or combat misuse), excludes any usage in the Console, and playground is named as part of that exclusion. An organization that has Legacy ZDR enabled for eligible Messages API and Token Counting API features therefore has no such coverage for what it does inside the Console interface.